**How much of incident containment should be automated or handed to agents, and what stays with people?**

Anthropic Cybersecurity Lead Michael Moore, planning for faster and overlapping incidents in "Seven security projects for defenders to start now" (December 18, 2026), advises deciding and documenting three groups of containment actions: those that run automatically, those the on-call responder can take alone, and those that need escalation. Revoking a session or isolating a laptop is easy to reverse, which makes it a good candidate for automation. Shutting down a revenue system is a business decision that the business should make before the incident, with thresholds recorded. Moore says agents are well suited to gathering evidence, building timelines, and drafting updates, while people should still own the major containment calls, disclosure, and what customers are told.